A compromised host has few places to send data when egress is denied by default. That control sits alongside others for containing an intrusion: treating each service-to-service request as though it arrived from the internet, so that it is authenticated and authorized, and isolating services by workload identity while keeping network segmentation as a backstop. Deployed agents get no exemption and need individual identities, narrow permissions and a sandbox. These are Anthropic's blast-radius recommendations, presented on December 18, 2026 by its Cybersecurity Lead, Michael Moore.